A developer at a fitness-coaching app was handed a key for the company's Microsoft Foundry resource. Her self-hosted Claude Managed Agents server has `inference.provider` set to `foundry`. She pasted the key into `ANTHROPIC_API_KEY`, and the server didn't use it.

Under the `foundry` provider the server ignores `ANTHROPIC_API_KEY`. A Foundry API key belongs in `ANTHROPIC_FOUNDRY_API_KEY`, and where you put that variable depends on the install:

* **Docker Compose:** Pass the variable to the server in the Compose stack. If that changes `.env` or `docker-compose.yml`, run `docker compose up -d`, since a restart doesn't reread those files.
* **Kubernetes:** Put it in the `cma-server-upstream` Secret.

One condition changes the Kubernetes step. If the server values file contains `earlierNames: true`, the Secret goes by another name, which is listed in the "Earlier object and command names" reference for self-hosted Claude Managed Agents.